**Q: After my skill publishes its page, I figured I'd attach the same thing as an .html download so the owner has a spare copy. That's fine in the small-business plugin, isn't it?**

No, the plugin's style rules prohibit that. `artifact-style.md`, the shared style file in Anthropic's small-business plugin, tells skills not to deliver a page twice. A skill publishes the artifact, which is the HTML page it built, and never also hands over the same content as a downloadable .html file. The file sums it up as "One page, one deliverable."

The short answer in chat is a separate matter. The artifact adds to the chat reply and never replaces it, so the owner still gets a brief answer there and turns to the published page for the full picture.